**Keeping the estimator from assuming reused geometry**

An estimator who sees path B on a quote line will understand that a prior part's proven geometry went into the model. That impression would be false when the prior model was missing and the part had to be built from the drawing instead. To prevent it, such a line is reported as path C2, the drawing-based path, along with the reason. The Claude for Manufacturing plugin gives Claude this instruction in its rfq-to-quote skill, whose design step requires naming the geometry path that actually ran.